**Reading a run's state from its latest status event**

Is an open dynamic workflow run busy or idle? In Claude Managed Agents (beta) the answer comes from the most recent status event for that run, provided it has received one. An interface should word the result with care. A run reported as running may have no thread working, and one paused following an interrupt can still carry the running label. The event behind that label is `workflow_run.status_running`.